**`CLAUDE_CODE_AUTO_MODE_MODEL`**

`CLAUDE_CODE_AUTO_MODE_MODEL` is an environment variable that runs Claude Code's auto mode classifier on a model other than the default. The classifier is the model that reviews actions in auto mode instead of you, and its default is Claude Sonnet 5. The variable requires Claude Code v2.1.302 or later and takes a full model ID, such as `claude-sonnet-4-6`. Your cloud provider's own full model IDs work too. Claude Opus 5 or later and Sonnet 5.5 or later aren't accepted.